**Telling an MCP server that sampling can use tools**

Support for the `tools` and `toolChoice` parameters, which enable tool use when sampling from an LLM, has its own declaration in the Model Context Protocol (MCP) 2026-07-28 schema. Sampling as a whole was deprecated in that protocol version under SEP-2577, but it is kept for at least twelve months. A client that handles these two parameters adds the `tools` sub-field under `sampling` in its `ClientCapabilities`:

```json
{
  "sampling": {
    "tools": {}
  }
}
```